# Lab: building a two-entry refusal fallback list

In this lab you write the list that drives the beta refusal fallback middleware of the Claude SDKs. The middleware acts when a beta-namespace Create a Message response has `stop_reason: "refusal"`, whatever the refusal's category, and it works through the list from first entry to last.

**Step 1: supply the list.** Every SDK that has the middleware accepts this option, and none gives it a default. Entries are shaped like the entries of the `fallbacks` request parameter.

```json
[
  {"model": "claude-opus-5", "speed": null},
  {"model": "claude-sonnet-5-5"}
]
```

**Step 2: keep `fallbacks` off the request.** The shared shape tempts people to paste the list into the request body as well. A request that sets `fallbacks` makes the SDK raise an error, and no call leaves the client.

**Step 3: read each entry field by field.** A field with a value overrides the request's value, a `null` field is dropped from the retry, and a field that the entry omits keeps whatever the request had. Inside `output_config`, those three rules apply to each subfield separately.

**Step 4: trace a request that sets `speed`.** The first retry changes `model` to `claude-opus-5` and has no `speed`. If that retry is refused too, the second one is built from the original request again, so it goes to `claude-sonnet-5-5` with the original `speed` restored. The first entry's `null` has no influence on it, because each retry applies a single entry.

When streaming in TypeScript, C#, Java or Ruby, only an entry's `model` and `speed` apply.